Four kinds of file path are flagged as possibly sensitive by one hookify example: paths ending in `.env`, paths containing `.env.`, paths containing "credentials", and paths containing "secrets". Hookify is a plugin in Anthropic's anthropics/claude-plugins-official repository whose rules support regex pattern matching. All four cases are covered by a single expression applied to the `file_path` field:

```yaml
pattern: \.env$|\.env\.|credentials|secrets
```

This pattern comes from the example rule named `warn-sensitive-files`.